To learn how long a prompt must be for caching, how caching fails, or what the usage fields are called on Amazon Bedrock, a developer reads the Bedrock prompt caching documentation, as AWS operates Amazon Bedrock (`bedrock-mantle`). On Claude in Microsoft Foundry, Claude Models on Google Cloud (Google managed), Claude Platform on AWS and the Claude API, a given model has one shared length threshold. That threshold is the model's minimum cacheable prompt length in Claude prompt caching.